**Q: I'm new to MCP events and a bit daunted. There's poll, push and webhook. Do I have to write three separate implementations on my server?**

No. The non-normative server SDK guidance in SEP-3415, the MCP Events Extension (created 2026-10-05), says that implementing events should be as simple as implementing tools. You write one function, called the check function, which looks for changes in your upstream system since a cursor. The cursor is an opaque, server-defined position that lets a client resume.

That single function backs all three delivery modes. The SDK handles the delivery mechanics and decides how to deliver based on what the client requested. It calls your function in different contexts depending on the mode, but your code does not need to distinguish between them.